**Message threads have no list, read, or delete operation**

Message threads, a beta feature of the Claude Messages API (header `message-threads-2026-08-12`), let a client upload a conversation once and then send only new messages on later turns. The platform offers no API that lists threads, reads a thread's contents, or deletes one. Removal is handled on the server: the API deletes each thread no more than 1 hour after its last use, with no call from the developer.